Optimization Function Selection, a skill in the bio-research plugin from Anthropic's knowledge-work-plugins repository, opens its key principles with two related points. The first is "Value Is in the Eye of a Belief System," so a scientist should make their own belief system explicit. The second is "Lead with Your Metric": the scientist should put the evaluation measure up front and not assume that others share the same framework.